The Service Account Workspace Member endpoints (List, Create, Get, Update, Delete) are beta Organization endpoints in the Claude API for managing which service accounts are members of a workspace. Each of the five requires an OAuth access token with the `org:admin` scope, from `ant auth login --scope org:admin` or a workload identity federation rule. Admin API keys are not accepted.

```
GET    /v1/organizations/workspaces/{workspace_id}/service_accounts
POST   /v1/organizations/workspaces/{workspace_id}/service_accounts
GET    /v1/organizations/workspaces/{workspace_id}/service_accounts/{service_account_id}
POST   /v1/organizations/workspaces/{workspace_id}/service_accounts/{service_account_id}
DELETE /v1/organizations/workspaces/{workspace_id}/service_accounts/{service_account_id}
```